A controller at a software reseller has seen AI-written SQL refer to tables that don't exist in her warehouse and to a margin metric her team has never used. She wants queries that match her actual model.

In Claude Cowork the fix is a working folder, one folder that Cowork reads from and writes to. She drags in the schema export (dbt models work too), the metrics library and the data dictionary, and points Cowork at it:

```
Analytics / EMEA-margin-question
  finance-schema.sql
  metrics-library.md
  data-dictionary.xlsx
```

Cowork reads the data model from there, so the SQL is written against her real tables and metric names rather than invented ones. When the task is done, Cowork writes the SQL, the result table and the answer memo back to the same folder, next to the files they were built from.